"Did we book the truck or only discuss it?" A moving company's relocation assistant on Claude Fable 5.1 can't answer after the app swaps the long chat for a summary that its own code requested. The quote number is gone too, and the move date has become "late spring."

That swap is client-side compaction. Of the six items in the recommended summarization prompt for Claude Fable 5.1, the final three address these losses:

```text
(4) exactly where things stand now — what has been covered, settled, or completed so far; (5) anything still open, unresolved, promised, or expected to happen next; (6) specific details that would be hard to reconstruct — names, numbers, dates, exact wording, links or references — kept exactly.
```

Item four records whether the truck is booked. A promised callback about storage survives under item five. The sixth keeps the quote number and date unchanged. The first three items, covering difficulties, approaches and decisions, belong in the prompt as well.